**`AWS_ACCESS_KEY_ID`, `AWS_SECRET_ACCESS_KEY` and `AWS_SESSION_TOKEN` in the Zoom scribe skill**

`AWS_ACCESS_KEY_ID` and `AWS_SECRET_ACCESS_KEY` are AWS credentials that the scribe skill of the partner-built Zoom plugin (Anthropic's knowledge-work-plugins repository) requires for batch jobs if pre-signed access is not used. `AWS_SESSION_TOKEN` is a temporary credential token, listed as "Often" required for batch. The skill's reference says the AWS credentials come from IAM or are STS-issued temporary credentials.

```bash
export AWS_ACCESS_KEY_ID="your_access_key_id"
export AWS_SECRET_ACCESS_KEY="your_secret_access_key"
export AWS_SESSION_TOKEN="your_temporary_credential_token"
```